Out of curiosity, an intern at a board-game company wrote a three-line script that always picks the longest option in the team's rules quiz. It scored far above random guessing. That quiz is the eval for their Claude API rules-referee bot.

The intern found an annotation artifact: a surface pattern, such as question length, keywords or option order, that lets a trivial baseline score well without solving the task. An eval health check looks for these deliberately. Run a no-op baseline or a majority-class baseline, which always gives the most common answer, through the same grader and compare its score with chance.

When such a baseline lands well above chance, the eval is partly measuring the artifact. The referee bot's score on this quiz then mixes real rules knowledge with whatever the pattern gives away.